**Test plan for a client that enables Resumable Messages**

Resumable Messages is a beta feature (header `resumption-2026-10-08`) that continues an unfinished turn with a resumption token. It is offered in beta on the Claude API, Claude Platform on AWS, Claude Models on Google Cloud, Microsoft Foundry and Amazon Bedrock. Bedrock excludes AWS GovCloud, and `bedrock-runtime` supports it through InvokeModel only, not Converse. The plan below uses `claude-opus-5-6`.

1. **Responses and streams.** The feature brings its own response fields, stop reasons and stream events. Feed the client a delta with `replayed: true` for output already shown. The display should not repeat it, and the assembled block should still include it.
2. **Tools.** Tool use follows special-case rules under this feature. Simulate an unfinished turn with no token, followed by a new `user` message. Each `tool_use` block, apart from skipped calls, needs a `tool_result` at the start of that message. Each `server_tool_use` or `mcp_tool_use` block that has no result and isn't skipped must be removed.
3. **SDK.** Use through the SDK has its own special rules, so test the SDK code path separately.
4. **Message threads.** Threads are also a special case. With no usable token, the client should send the full conversation in a new create request unless it only adds a `user` message. It should do the same when that request returns `thread_not_found`.
5. **Batches.** The Message Batches API has dedicated rules for this feature, so give batch jobs their own tests.
6. **Refusals.** Fallback lets a different model take over a turn that the first model refused. When the client instead continues a refused turn with a `user` message, it must send error results and must not run the calls.